**I've never written a line of code in my life. A friend told me I could still make a little game with Claude just by talking to it. Was she right?**

She was right. The feature is called artifacts, and it lets you create shareable apps, tools and games by describing your idea to Claude in conversation. No coding is needed on your part: you tell Claude what you have in mind, and it creates the artifact. In its June 25, 2025 announcement, Anthropic put the claim this way: "Artifacts turn anyone into an app creator—no coding needed."